**Triage log: three requests to an internal Claude automation team**

The team maintains a shared service built on the computer use tool, which lets Claude take screenshots and operate the mouse and keyboard of a virtual desktop.

**Request 1: collect listed prices from several retail websites.** Redirected. Nothing in this job leaves the browser, so the browser use tool suits it better than desktop control. With that tool Claude navigates, reads and interacts with webpages inside a browser environment that the team hosts.

**Request 2: move a Claude Opus 4.7 testing agent to Microsoft Foundry (hosted on Azure).** Blocked as written. Computer use on Opus 4.7 is a beta feature requiring the `computer-use-2025-11-24` header, and Azure-hosted Foundry is the one platform that does not list it. It is listed on the Claude API, both Google Cloud offerings, Foundry (hosted on Anthropic), Amazon Bedrock, Amazon Bedrock (bedrock-runtime) and Claude Platform on AWS. The requester can choose Anthropic-hosted Foundry and keep the model, or keep Azure hosting and change the model. Claude Sonnet 5.6 is one candidate: computer use is available for it, not beta, on both Foundry hostings and on every other platform except Amazon Bedrock.

**Request 3: retrieve last week's screenshots from Anthropic to debug a failed run.** Reassigned to the team's own storage. Computer use is a client-side tool, meaning the team's application executes each action, so screenshots and files are captured and stored in the team's environment and not by Anthropic. Because the application controls where that data lives, the tool is eligible for zero data retention, subject to the restrictions on Covered Models.